Anyone who contributes to the Model Context Protocol (MCP) project is a Contributor, an established and active one can become a Member, and an area steward is a Maintainer. Technical leadership sits with Core Maintainers, and ultimate authority with the Lead Maintainer role. Alongside these five runs a parallel track, the Community Moderator. Together they make up the six roles defined by SEP-2148, "MCP Contributor Ladder", which was created on 2026-01-15.